**Reusing earlier analysis in a bug-finding step**

Working out a program's entry points and threats a second time is unnecessary when an earlier step has already done it. The Claude Cookbook vulnerability detection pipeline, written in Python with the Claude Agent SDK, first builds a threat model and then hands that text to the agent that hunts memory-safety bugs, together with this instruction:

```text
Focus on the entry points and threats identified here; you do not need to
re-derive them.
{threat_model}
```

The `{threat_model}` placeholder is filled in by an f-string, and these lines are part of the prompt named `FIND_PROMPT`.